**Borrowing Anthropic's car insurance task list for Claude. Does a follow-up question about a quote count as general guidance or product information?**

It counts as product information. In the example from Anthropic's customer support agent guide, the two tasks divide like this.

"Greeting and general guidance" covers warmly greeting the customer, initiating the conversation, and providing general information about the company and the interaction.

"Product information" covers four items: providing information about electric vehicle coverage, answering questions related to unique electric vehicle insurance needs, answering follow-up questions about the quote or insurance details, and offering links to sources when appropriate.

The remaining two tasks in that list are conversation management and quote generation.